Some tasks take more than one round of tool calls, such as checking a calendar and then booking a meeting. With the Claude API, code handles this by repeating a cycle: execute the tools that the response requested, add the response's content to `messages` under the `assistant` role, add the `tool_result` blocks under the `user` role, and send a new request (`client.messages.create()` in the Python SDK). The repetition ends when `stop_reason` is no longer `"tool_use"`, and the final text can then be read. This cycle is the hand-written agentic loop.